**Surely an open-ended helper on Claude Managed Agents is more useful with web access on, just in case?**

"Just in case" is not the test. A general-purpose or open-ended agent keeps both `web_fetch` and `web_search` off. In TypeScript that is done in the agent's toolset entry:

```typescript
{
  type: "agent_toolset_20260401",
  default_config: { enabled: true, permission_policy: { type: "auto" } },
  configs: [
    { name: "web_fetch", enabled: false },
    { name: "web_search", enabled: false },
  ],
}
```

Set `enabled` to `true` on one of them only when the job, as it was described, needs the web. If you are building the agent for someone else, leave the tools off and tell them how to switch them on. Note also that the `auto` policy shown here can pause a call for approval, which should be answered `deny` when nobody is watching.